**A model that is missing after a region change**

Switching regions on Google Cloud's Agent Platform (the Google managed Claude service) calls for a check that each Claude model you use is available in the new location. Availability is not the same everywhere. Certain models can't be had in a specific region at all, because they are offered solely on `global` or in a multi-region location, of which `eu` and `us` are examples.